`/confidential_client` is the ending of the URL of a second Client ID Metadata Document (CIMD) that Claude can present to a connector's authorization server. Claude can use it when the server's metadata lists `private_key_jwt`, and it then authenticates with a signed client assertion instead of as a public client. On Enterprise Managed Auth exchanges, which connect an organization's users without a consent screen, this can happen even when `"none"` is absent from `token_endpoint_auth_methods_supported`. On other sign-ins, Claude does it only for some servers.